**Q: Which Zoom report types does the Zoom plugin's usage-reporting guide list?**

Four of them. The "Usage Reporting & Analytics" guide in the partner-built Zoom plugin (part of Anthropic's `knowledge-work-plugins` repository) describes them this way:

| Report | What it contains |
|---|---|
| Daily usage | Meetings per day, minutes used |
| Meeting details | Participant list, join/leave times |
| Webinar reports | Attendee, Q&A, poll data |
| Billing reports | Usage for billing purposes |

For a question such as how many meetings ran on a given day, the daily usage report is the match. Who was in a specific meeting and when they joined or left comes from meeting details, while poll and Q&A data belong to the webinar reports.